# Worked example: tracing two compactions through Claude Code hooks

A developer registers a `PreCompact` hook and a `PostCompact` hook in Claude Code. Compaction replaces the conversation with a compacted state and generates a summary. The first hook runs before that operation and the second runs after it.

**First compaction: the developer runs `/compact` with no text.** The PreCompact hook receives this input:

```json
{
  "session_id": "abc123",
  "transcript_path": "/Users/.../.claude/projects/.../00893aaf-19fa-41d2-8238-13269b9b3ca0.jsonl",
  "cwd": "/Users/...",
  "hook_event_name": "PreCompact",
  "trigger": "manual",
  "custom_instructions": null
}
```

The first four fields are common input fields. The last two come with this event. `custom_instructions` is `null` here because nothing followed `/compact`. Had the developer passed text to the command, the field would contain it.

After the operation completes, a PostCompact hook with the `manual` matcher fires. Its input includes `"trigger": "manual"` and `compact_summary`, which holds the conversation summary that was just generated, and the hook can write that value to a log.

**Second compaction: the conversation reaches the auto-compact window.** This time PreCompact sees `trigger` set to `auto`, and `custom_instructions` is `null`, as it is for every `auto` trigger. A `null` value therefore doesn't show how compaction started, so the hook reads `trigger` for that.

The developer's `manual` PostCompact hook doesn't fire for this one, and its summary is missing from the log. PostCompact shares its two matcher values with PreCompact. `manual` covers `/compact`, while `auto` covers both auto-compact at the auto-compact window and idle compaction. Registering the logging hook for `auto` as well captures `compact_summary` in all three cases.